Extra tests, documentation, or small supporting files alongside a code change, written in the style of the repository but never requested, are a known tendency of Claude Sonnet 5.5. Lowering effort, the model's main thinking control, doesn't remove the habit, since it shows at all levels, though higher levels bring more of it. The edit that the user actually asked for remains close to the request.